A car dealership group learns that a salesperson built a personal pricing plugin with wrong discount tables and shared it with coworkers. The IT developer hopes to suspend it by script for a few days while the salesperson corrects it.

The Claude Enterprise Plugins API offers no temporary option here. Reversible withholding, by setting installation settings to `not_available`, applies to organization-owned plugins. A member-owned plugin can be withheld through this API only by deleting it, and only when its marketplace is `manual`.

That delete is `DELETE /v1/organizations/plugins/{plugin_id}`, with an Enterprise Admin API key holding the `write:plugins` scope. It cannot be undone: every version goes, the shares are withdrawn, and the salesperson loses the plugin too. The developer should run it only if permanent removal is acceptable.